**Email to a new teammate: how thinking works on Claude Mythos 5.1**

Hi Tomas,

You asked where our Claude Mythos 5.1 code sets its thinking budget. It has none, and here is why.

Setting `budget_tokens` by hand is extended thinking, the manual mode of earlier models. Claude Mythos 5.1 uses adaptive thinking, which is always on. The model itself judges how much thinking a request needs, and our means of steering that judgment is the effort parameter.

When we leave effort unset on the Claude API, Claude Mythos 5.1 runs at `high`. Keep this in mind for the comparison you are planning, because the defaults are uneven. Claude Fable 5.2 also starts at `high`, while Claude Opus 5.6, Claude Sonnet 5.6 and Claude Haiku 5.5 start at `medium`. If you add a model that shows no default effort, it does not support the parameter at all.

Several specifications are equal across those five models: each has a context window of 1M tokens, a max output of 128K and adaptive thinking. One difference hides in that last item. The "always on" label applies to Claude Mythos 5.1, Fable 5.2, Opus 5.6 and Sonnet 5.6, whereas Claude Haiku 5.5 is listed simply as adaptive.

Check your test questions against the reliable knowledge cutoff too. That is the date through which a model's knowledge is most extensive and reliable. Claude Opus 5.6 and Claude Sonnet 5.6 reach October 2026. Claude Mythos 5.1, Claude Fable 5.2 and Claude Haiku 5.5 reach June 2026. A question about an August 2026 event falls inside the cutoff for two of your models and outside it for three.

Best,
Ines